**Why a Claude Code impact report has no dollar figures**

A single bad number can discredit everything else on a page, and a dollar figure, an "hours saved" total or a split of spend by activity would each be a guess presented as a measurement. That is the reasoning in the README of the Receipts plugin for Claude Code. Receipts therefore reports none of the three by design, and it keeps only content intended to hold up when a reader pushes back.